On the Members page of claude.ai organization settings (https://claude.ai/admin-settings), **Sign out everywhere** lets a Claude Enterprise owner sign a member out when no Admin API key exists yet. It matches the Admin API's beta sign-out endpoint in ending the same sessions, trusted devices and OAuth tokens, and it removes the same push-notification registrations. The action has one exception: an owner can't apply it to their own account, and instead signs out their own sessions from their account settings in claude.ai.